A logistics company has a Go service that drafts delivery-delay messages with Claude in Microsoft Foundry. After a configuration edit, requests fail with `Invalid model parameter`. A colleague had given the deployment a custom name, and the service now sends something else.

On Foundry, requests identify a deployment by its name. Deployment names match model IDs by default, but custom deployments created in the Foundry portal can be named differently, and API requests must use the deployment name.

The fix for `Invalid model parameter` has two parts. Set the model field to the deployment name; the field is `Model` in the Go and C# SDKs and `model` elsewhere. Then open the Foundry portal and confirm that the deployment exists and is configured correctly. The developer copies the exact name from the portal into the service's `Model` field.